`TryPickContentBlockDelta` and `TryPickText` are the two checks that extract text from stream events in Claude's C# SDK when using the beta tool runner, the helper that automates tool calls. The first is called on the event and yields a delta event. The second is called on that event's `Delta` and yields a text delta, whose `Text` property holds the string to print.

```csharp
await foreach (var stream in runner.Streaming())
{
    await foreach (var streamEvent in stream)
    {
        if (
            streamEvent.TryPickContentBlockDelta(out var deltaEvent)
            && deltaEvent.Delta.TryPickText(out var textDelta)
        )
        {
            Console.Write(textDelta.Text);
        }
    }
}
```